The database behind a sheet-music shop's Claude assistant has one column called `attachment_id`. While writing the "remove this score" feature, the developer cannot tell whether that column holds the right value.

A file attached to a Claude Managed Agents (beta) session goes by two IDs in the Anthropic Java SDK. `file.id()` comes back from the upload and is what attaches the file. `resource.id()` comes back from `resources().add(...)`, looks like `"sesrsc_01ABC..."`, and is what detaches it.

```java
var resource = client.beta().sessions().resources().add(session.id(), ResourceAddParams.builder()
    .betaManagedAgentsFileResourceParams(BetaManagedAgentsFileResourceParams.builder()
        .fileId(file.id())
        .build())
    .build());

client.beta().sessions().resources().delete(resource.id(), ResourceDeleteParams.builder()
    .sessionId(session.id())
    .build());
```

So the shop needs two columns, one for the uploaded file and one for the resource. A quick look at the stored values settles the original doubt: an ID beginning with `sesrsc_` is the resource ID that the removal feature passes to `delete`.